A startup's first infrastructure hire finds that a founder made an access group in the company's Anthropic organization months ago. She wants Terraform to manage that same group without creating a second one. The Anthropic Terraform provider (public beta) supports importing an existing RBAC (role-based access control) Group by its ID with the `terraform import` command. Given a resource block like this one:

```terraform
resource "anthropic_beta_rbac_group" "example_beta_rbac_group" {
  name = "Engineering"
}
```

she runs the import against that resource address:

```shell
terraform import anthropic_beta_rbac_group.example_beta_rbac_group '<rbac_group_id>'
```

The placeholder `<rbac_group_id>` is replaced with the ID of the existing group, and "Engineering" is only a sample name. The import takes the ID and not the group's name, whose uniqueness is not enforced.